Claude Home Screen widgets draw on a plan's usage limits in two ways, according to Anthropic's December 14, 2026 beta announcement. Creating a widget counts toward the limits, and so do the requests a widget makes to Claude, even when the Claude app is closed. Once the user is past the limit, widgets use the user's usage credits, provided the user has turned those credits on.